**Working credentials and model access aren't the only prerequisites on Bedrock**

Valid AWS credentials and a correct ID such as `global.anthropic.claude-opus-5-6` may still not get a response from Amazon Bedrock. Some Claude models also depend on your account's data retention setup, which you should sort out ahead of the first request. When retention is turned off and the account isn't confirmed for zero data retention, Bedrock rejects Claude Opus 5.6 requests. The model's card among AWS's Anthropic model cards explains how to turn on 30-day retention. Models that carry this kind of requirement are called Covered Models.